**Using `CLAUDE_CODE_RETRY_WATCHDOG=1` in Claude Code. Any way to bound the wait?**

Use `CLAUDE_CODE_RETRY_WATCHDOG_MAX_WAIT_MS`, which needs Claude Code v2.1.295 or later. While the watchdog is on, this variable limits how many milliseconds each API request may spend waiting out `429` and `529` capacity errors. After the allowance is used up, the next error of that kind ends the request.

```bash
export CLAUDE_CODE_RETRY_WATCHDOG=1
export CLAUDE_CODE_RETRY_WATCHDOG_MAX_WAIT_MS=1800000
```

Here `1800000` means 30 minutes. Write the value as a positive whole number in plain digits. The limit is counted per request, and if you leave the variable unset there is no limit on the wait.